**Model removals and the haiku-3 deprecation in the Ruby SDK**

Version 1.3.0 of the Anthropic Ruby SDK, released 2025-07-28, removed older models that were already deprecated. A separate change in version 1.23.0, released 2026-02-19, deprecated haiku-3. The first change took models out of the SDK, while the second marked a single model as deprecated in the same release that added top-level cache control.